Tomás builds plugins for his company's mobile team. One of them relies on a helper plugin that the platform team publishes in its own catalog, named `platform-tools`. He has been thinking of copying the helper into his catalog and keeping the two copies in step.

Copying is unnecessary. In Claude Code, each catalog is a plugin marketplace defined by a `marketplace.json` file, and that file can name other marketplaces whose plugins may be installed as dependencies. The top-level field is `allowCrossMarketplaceDependenciesOn`, an array of marketplace names:

```json
"allowCrossMarketplaceDependenciesOn": ["platform-tools"]
```

The strings are marketplace names, the part that users type after `@` in a plugin id, and not plugin names. The dependency itself goes in the plugin entry's `dependencies` array, where an item can take the form `"name@marketplace"`, for example `"build-helper@platform-tools"`.